After every clean build, a QA tester named Idris drags a pile of library files and a settings file by hand into the folder where the new Zoom Meeting SDK executable lands. He asks whether Visual Studio can do the copying itself.

It can, through a post-build event, a command that runs after the build. The Meeting SDK Windows reference in the partner-built Zoom plugin for Claude, found in Anthropic's knowledge-work-plugins repository, puts two lines under Build Events → Post-Build Event → Command Line:

```cmd
xcopy /Y /D "$(SolutionDir)SDK\$(PlatformTarget)\bin\*.*" "$(OutDir)"
xcopy /Y /D "$(ProjectDir)config.json" "$(OutDir)"
```

The reference says this copies all SDK DLLs and `config.json` to the output directory. The first line takes everything in the SDK's `bin` folder under the solution directory. The second takes `config.json` from the project directory, so that is where Idris should keep the file.